**Responsibilities, citation and licensing when using the nextflow-development skill**

Running an analysis and publishing it are separate acts, and Anthropic's nextflow-development skill addresses both. The skill is part of the bio-research plugin in the knowledge-work-plugins repository, and it runs three nf-core bioinformatics pipelines: rnaseq for gene expression, sarek for variant calling and atacseq for chromatin accessibility.

On intended use, the skill's disclaimer says that it is meant for educational and research purposes. It should not be treated as production-ready until it has been appropriately validated for the particular use case. Two duties fall on users: ensuring that their computing environment meets the requirements of the pipeline, and verifying the results of the analysis.

On credit, the skill asks anyone who publishes results to cite the appropriate pipeline. The wording of the citation does not have to be composed from scratch, because each nf-core repository contains a CITATIONS.md file with the citations. The example given is for rnaseq at version 3.22.2: https://github.com/nf-core/rnaseq/blob/3.22.2/CITATIONS.md. A lab that ran sarek would turn to the CITATIONS.md file in the sarek repository instead.

On licensing, the skill records the terms of the software it depends on. The NCBI SRA Toolkit is public domain. Nextflow is distributed under the Apache License, Version 2.0. The nf-core pipelines themselves are under the MIT License.